**Gmail connector: example requests**

The Gmail connector, once turned on in a Claude conversation, handles both questions that need your email and requests to write one. Examples include:

* "What did Sarah say about the project deadline?"
* "Find emails about the Q4 budget review"
* "Draft an email to the sales team about next week's review"

You can follow up in the same conversation to ask Claude for more detail, find related threads, or summarize a longer exchange.